**The life of a participant's data, as the clinical-trial-protocol skill describes it**

In Anthropic's anthropics/healthcare repository, the clinical-trial-protocol skill describes how trial data are handled from entry to archive.

*Entry.* A participant is represented by a unique subject identification number. The study database holds age but no date of birth, and it holds no name, address or medical record number. The link between number and identity lives in the site master log, stored separately in a locked location.

*Storage and transfer.* Servers for electronic data are password-protected and encrypted, while paper goes in locked cabinets. Routine transfers to the sponsor are encrypted and exclude Protected Health Information (PHI). When identifiable data must travel, as in serious adverse event (SAE) reporting, secure methods are used.

*Added terms for EU participants or sites.* In that case the General Data Protection Regulation (GDPR) applies. Sponsor and sites enter a Data Processing Agreement, and a Data Protection Officer is appointed if required. Processing rests on participant consent and on legal (regulatory) obligations. Participants hold rights of access, rectification, erasure, data portability and restriction of processing.

*Planned closure.* Once the last participant completes the last visit, all data are collected and entered and all queries are resolved. The database is locked, the statistical analysis is performed and the final study report is prepared. Close-out visits occur at all sites, and the study records are archived.

*Retention.* The GDPR guidance asks for a specified retention period and cites ICH-GCP: at least 2 years after last approval, or longer where regulations demand it.